**`tls handshake failed` in the proxy log. Claude Platform MCP tunnel. Who rejected what?**

The proxy writes that line when Anthropic rejects the proxy's certificate during inner TLS, which is the TLS connection from Anthropic to your proxy. In MCP tunnels (research preview), inner TLS is the second of three layers where a request can fail. It comes after the outbound connection to the tunnel edge and before routing and IP validation toward the upstream MCP server.

Turn your attention to the server certificate. Confirm that it is unexpired, that its Subject Alternative Name matches `*.<tunnel-domain>`, and that the CA that signed it is registered with Anthropic for this tunnel.